Moving a request to `claude-opus-5-5` can produce a 400 error if the request tries to switch thinking off or on explicitly. Claude Opus 5.5 shipped on September 22, 2026 with thinking that could not be disabled, and it refused `thinking: {"type": "enabled", ...}` just as it refused `thinking: {"type": "disabled"}`. Deleting the `thinking` field removes the cause of that error. For more or less thinking on Claude Opus 5.5, the control to use is the effort parameter.